Some acquired contracts say nothing about whether they can be assigned, and the answer then depends on the law that governs them. For such a contract, Claude is instructed to look up the governing-law default on assignment, cite the rule that controls, put the contract in Tier 2 and raise a flag so an attorney reviews it. The post-closing integration-management skill in the corporate-legal plugin of Anthropic's claude-for-legal labels this situation with the mechanism value `silent`.